**Questions and answers about AI Fluency for Scientists (beta)**

*What is it, and how long does it take?*
It is a structured Claude Academy program, in beta, on approaching scientific work in an AI-fluent way. Its 40 lessons add up to about 3 hours.

*Do I get a badge at the end?*
No. The course offers no completion badge.

*What will I be able to do afterward?*
The course names three abilities: getting help with the analysis of sensitive data without sharing the data; asking for checkable answers that show their code, assumptions and sources; and handing off a whole workflow, then testing whether the result deserves trust.

*How is it organized?*
There are six sections. It opens with "Lay the groundwork" and "Give AI the context and goals it needs." The middle two are "Build good habits for working with AI" and "Learn to work agentically." It closes with "Find the edge of Claude's evolving capabilities" and "Set benchmarks for the progress that matters to you."

*Does it cover writing?*
Yes. Lesson 20, "Write with AI, and stay accountable for what you send," takes 7 minutes and belongs to the section on good habits. It holds that you are responsible for anything you send even when AI helped, and that a reader should not be expected to spend more time on a text than its writer did.

*Why build my own benchmark when public scores exist?*
Public scores say little about your own work, and new models arrive often. A personal benchmark shows in minutes whether a new model does your tasks better.